**Q: I assume that if my mask regex matches nothing, Claude Code fails safe and blocks the file. Correct?**

Not by default. The `onExtractNoMatch` field on a `mask` entry in `sandbox.credentials.files` governs the case where `extract` or `decode` finds nothing to mask:

- `"warn"`, the default, leaves the real file readable in the sandbox.
- `"deny"` makes the file unreadable.
- `"error"` halts sandbox setup until you repair the configuration.

If your pattern could miss, choose `"deny"`. Be aware that Claude Code handles `deny` as `error` whenever the read block wouldn't actually be enforced. That happens if you have disabled filesystem isolation, or if a `sandbox.filesystem.allowRead` entry re-opens the same path.